Get Chat Project Usage is an endpoint in the Apps part of Anthropic's organization analytics API. A caller reaches it with an HTTP GET request to this path:

```
GET /v1/organizations/analytics/apps/chat/projects
```

The response reports activity broken down by project, and it covers one given day. Results come back with cursor-based pagination, meaning they are split into pages and a cursor marks the position from which the next page continues.